The proxy at Hana's publishing company asks for a login, so she wrote a service account's name and password straight into the proxy address in Claude's managed settings. Claude carried on as if the setting weren't there.

Claude Desktop on 3P (1.44121.1 or later) pins a proxy with `egressProxyUrl` or a proxy auto-configuration script with `egressProxyPacUrl`. Neither key accepts a URL with embedded credentials (`user:password@`), and neither accepts a SOCKS URL. When the `egressProxyUrl` address includes a user name and password, or doesn't start with `http://` or `https://`, the app ignores the key and follows the OS proxy settings.

Hana should remove the credentials. For a proxy that needs a login, she runs a local forwarding proxy on the device, such as Cntlm or Px, which authenticates to the company proxy, and sets `egressProxyUrl` to `http://127.0.0.1:<port>`.